**Choosing between MDM profiles and a hosted endpoint for Claude Desktop**

Start by counting how many distinct Claude Desktop configurations the fleet needs. A single configuration, or a handful scoped to groups, is easier to ship through MDM (mobile device management), since most MDMs can distribute profiles by role. The count grows past that when every user needs separate gateway credentials or OpenTelemetry attribution, or every team needs its own model allowlist. In those cases, or when the organization lacks MDM entirely, the fitting option is a bootstrap server: an HTTPS endpoint that authenticates each user and returns their configuration.